Eight questions make up the assessment that a student meets at the end of the Claude Academy course on AI fluency aimed at students. The course is titled "AI Fluency for students", and the 8-question set is its final course quiz. Someone asking how this course concludes, or how many questions its closing quiz holds, has the answer in that number: the course finishes with a quiz, and the quiz has 8 questions.